# Troubleshooting dates and missing days in Get Activity Summaries

These entries cover `GET /v1/organizations/analytics/summaries`, the Claude API endpoint that returns daily activity summaries to Claude Enterprise organizations using an API key with the `read:analytics` scope.

**An error says the date is too recent.** Data typically becomes available with a 1-day lag, and the lag varies by query. The error names the latest available day, so read that date from the message and adjust the request. To always end on the freshest data, omit `ending_date`. Its default is the most recent available day + 1, and the last entry then covers the most recent available day.

**The last day you asked for is missing.** `ending_date` is exclusive. For data through March 31, 2026, send `ending_date=2026-04-01`. The value can be today at the latest.

**You need activity from 2025.** The endpoint cannot supply it. The required `starting_date`, an inclusive UTC date in YYYY-MM-DD format, has a floor of 2026-01-01.

**The period is longer than a year.** One request may span 366 days at most, so divide a longer period into several ranges.

**A recent number changed between two runs.** Values may be revised by a few percent over the days after they first appear. Fetch recent days again before treating stored figures as settled.

**Setting `limit=10` still returns every day.** The parameter accepts 1 to 1000 and defaults to 100, but it does not yet shorten the series. All entries, up to 366, currently arrive in a single page. Narrow the date range to receive fewer rows.

**`next_page` is null on a long range.** Nothing was cut off. The field is currently always null, so there is never a cursor to pass in `page`.